**`Audience`, `SigningAlgorithm` and `DurationSeconds`**

`Audience`, `SigningAlgorithm` and `DurationSeconds` are the arguments given to the boto3 method `get_web_identity_token` when a Python workload requests an identity token for Claude API Workload Identity Federation. The region is set on the client instead:

```python
import boto3

sts = boto3.client("sts", region_name="us-east-1")
resp = sts.get_web_identity_token(
    Audience=["https://api.anthropic.com"],
    SigningAlgorithm="RS256",
    DurationSeconds=300,
)
jwt = resp["WebIdentityToken"]
```

Note that `Audience` is written as a list. The matching AWS CLI example uses identical values: the same audience, `RS256`, 300 seconds and `us-east-1`.